The `webhook-id` header and the body's top-level `id` are interchangeable as deduplication keys for Claude Managed Agents webhooks, the notifications that Anthropic POSTs when a resource changes state. Both hold one per-event value, for example `whe_9d5c1f7e...`, and both keep it on every retry. In a Flask route using the Anthropic Python SDK, the two variables at the end of this excerpt are equal:

```python
event = client.beta.webhooks.unwrap(
    request.get_data(as_text=True),
    headers=dict(request.headers),
)
key_from_header = request.headers["webhook-id"]
key_from_body = event.id
```